**While grepping a legacy PHP repo I found the string `files-api-2025-04-14`. What is it, and can it go?**

It's the beta header that older code sends with requests to Claude's Files API, the feature for uploading a file and then referring to it by ID in messages. The Files API is now out of beta, so the code can move to `$client->files` with no header, provided the Anthropic PHP SDK is at 0.43.0 or later. Upgrade first if the repo is on an earlier release.

One behavior differs between the two styles. Requests that send the header get `expiresAt` back only when a file has an expiry set. Without the header, a file with no expiry reports `expiresAt` as `null`, so check any code that reads that property.